At a careers platform, the head of product doubts that the Claude-powered résumé coach really gives the advice its score suggests. She asks that the actual conversations sit next to the code, so anyone can read what the coach said on the day it was approved.

That request is the case for one particular option in the claude-api skill's `/claude-api build-eval` workflow: committing the eval and its transcripts. The transcripts live in `traces/` under `.claude/hillclimb/<flow>/`. The recommended option commits the runner, inputs, grader and flow directory without `traces/`, and committing `traces/` as well is only worth it when the transcripts themselves are evidence the user wants in the repo. Here they are, so the team chooses it after seeing the quoted file count and size. A team that only needs to rerun the eval later has no such reason and leaves `traces/` out.